**`left_mouse_down`, `left_mouse_up` and `hold_key`: withholding defaults**

`left_mouse_down`, `left_mouse_up` and `hold_key` are enabled by default in the Claude API's browser use tool. An executor (your code that performs the calls) without low-level pointer or key-hold control can switch them off:

```json
{
  "type": "browser_toolset_20260801",
  "configs": {
    "left_mouse_down": { "enabled": false },
    "left_mouse_up": { "enabled": false },
    "hold_key": { "enabled": false }
  }
}
```

The three then vanish from the definition Claude receives. A call naming one of them remains possible, and the executor answers it with an error result.